A product manager who scripts his own tools set up an MCP server months ago and named it `workspace`. After updating Claude Code he sees a warning, and that server is not loaded. He also suspects that a second server connects but offers nothing.

Claude Code 2.1.128 explains the first problem and helps with the second. That release made `workspace` a reserved MCP server name, so existing servers with that name are skipped with a warning. Because the name is the cause, he gives the server a different one in his configuration.

For the second server he runs `/mcp`. The same release made that command show the tool count for connected servers and flag servers that connected with 0 tools, so he can see whether his suspicion is right.